Session output files in Claude Managed Agents (beta) are the files an agent produces during a session. They can take a few seconds to appear in the session's file listing after the session goes idle. A program that lists files at that moment, for example with `client.Beta.Files.ListAutoPaging` in the Anthropic Go SDK, should run the listing again if a file it expects is absent.